**Practice set: reading unfamiliar response shapes with the Anthropic Go SDK**

These exercises use an illustrative response union, a type whose value is one of several variants. The `JSON` field holds per-property metadata.

```go
type AnimalUnion struct {
	// From variants [Dog], [Cat]
	Owner Person `json:"owner"`
	// From variant [Dog]
	DogBreed string `json:"dog_breed"`
	// From variant [Cat]
	CatBreed string `json:"cat_breed"`

	JSON struct {
		Owner respjson.Field
	} `json:"-"`
}
```

**1. Why do `DogBreed` and `CatBreed` share one struct, and how do you handle dogs and cats separately?**

The SDK flattens a response union, so the struct lists every possible field from each object variant. Convert it with a method of the form `.AsFooVariant()`, or switch on `.AsAny()` when the union provides that method:

```go
switch animal.AsAny().(type) {
case Dog:
	fmt.Println("dog")
case Cat:
	fmt.Println("cat")
default:
	panic("unexpected type")
}
```

**2. Another response union has a field whose name begins with `Of` and whose tag is `json:"...,inline"`. What is it?**

It is a primitive value of that union. Such fields are placed alongside the object properties.

**3. `animal.JSON.Owner.Raw()` returns `""` for one response and `"null"` for another. What differs?**

The first response omitted `owner` (the value equals `respjson.Omitted`), and the second sent an explicit null (the value equals `respjson.Null`). `.Raw()` returns the raw JSON, so a numeric property sent as `1` would read `"1"`.

**4. The Claude API returns `my_unexpected_field`, which your SDK version's struct `res` doesn't define. Read it.**

Look it up in `ExtraFields`, a `map[string]respjson.Field` of unspecified properties: `res.JSON.ExtraFields["my_unexpected_field"].Raw()`.